# Worked example: proving that Claude Tag's GitLab access works

Priya administers Claude Tag for her organization. She once configured GitHub access through the GitHub App path and expects to find a similar Claude app for GitLab. None exists: GitLab access follows a different route, in which Claude gets its own GitLab user and that user's personal access token is added as a connector. Priya creates `claude@yourcompany.example.com`, adds it to her team's GitLab group, generates a `glpat-` token with the read-only `read_api` scope, and connects it.

She then runs two tests in a channel where GitLab applies.

The first asks Claude what it can reach:

```
@Claude what can you access from this channel?
```

GitLab is in the answer, which tells her the connector is active in that channel.

The second exercises the token against real data. Staying in the same channel, she asks Claude to list the open issues in one of her team's GitLab projects. Claude returns them and never prompts for credentials. Agent Proxy injects the token on every API request to the GitLab host, at the network boundary outside the sandbox, so nobody has to paste a secret into the conversation.

The two tests answer separate questions. One shows that GitLab applies to the channel, and the other shows that Claude can retrieve project data through the GitLab API. Listing issues is a read, so it fits the scope Priya chose. Creating or updating issues, posting comments and acting on pipelines would require a token with the `api` scope.